An operations lead at a retail company keeps an inventory of every add-on that staff attach to Claude. The marketing team wants one for TikTok ads, and he has to record how many actions it offers and what they are called.

The plugin is TikTok for Business, and its listing in the Claude marketplace names 24 tools. They belong to the TikTok for Business MCP Server, which the listing describes as a Model Context Protocol (MCP) bridge between Claude and the TikTok Ads platform. Six of the 24 are:

```
advertiser_info_get
auth_advertiser_get
bc_get
identity_get
identity_video_get
page_get
```

The listing gives the tools by name only, so he copies the identifiers exactly as written and enters 24 as the count. The full list appears under "Tools" at claude.com/marketplace/plugins/tiktok-for-business.